# Troubleshooting: Claude Evaluations, Vertex AI Access, Output Length and Tool Calls

These entries draw on the Claude Cookbook guide "Retrieval augmented generation" (July 2, 2024) and the evaluation answers recorded in it.

**The end-to-end RAG evaluation seems slow, or it hits rate limits.**
The end-to-end evaluation checks whether the final answers of a retrieval augmented generation (RAG) pipeline are correct. Slowness is expected: the recorded run handled 100 questions, and each took about 4 to 6 seconds. Checkpoint lines such as `Processed 90/100 questions. Current Accuracy: 0.8000` show that it is advancing. Whether a full run meets rate limits depends on your usage tier. Consider skipping the full evaluation if you need to save tokens.

**You have not yet authenticated for Claude models on Vertex AI.**
Authentication with GCP comes before access to Claude on Vertex AI. Run:

```bash
gcloud auth application-default login
```

**Claude returns more than the one token you wanted.**
Give `max_tokens` a value of 1, which restricts the response to a single token:

```json
"max_tokens": 1
```

**A tool call contains information the user never supplied.**
Check which model handled the request. In the comparison written for the older Claude 3 models, Claude 3 Sonnet was more likely to infer or fill in missing information for a tool call on its own. Claude 3 Opus, facing the same gap, was more likely to ask for clarification. These were tendencies rather than guarantees, and the comparison covers only those two models.